**Q: I assumed the Zoom Meeting SDK for Linux only hands you one blended audio stream, so you can't get a single speaker. Is that right?**

A: No, you can get both. The raw audio delegate, `IZoomSDKAudioRawDataDelegate`, has two callbacks in the Linux Meeting SDK guide of the Zoom plugin for Claude. `onMixedAudioRawDataReceived` delivers PCM audio mixed from all participants. `onOneWayAudioRawDataReceived` delivers audio from a specific participant and carries an extra `uint32_t node_id` argument. Both receive an `AudioRawData*`, and the bytes are read with `data->GetBuffer()` and `data->GetBufferLen()`.

```cpp
void onMixedAudioRawDataReceived(AudioRawData* data) override {
    // Process PCM audio (mixed from all participants)
    pcmFile.write((char*)data->GetBuffer(), data->GetBufferLen());
}

void onOneWayAudioRawDataReceived(AudioRawData* data, uint32_t node_id) override {
    // Process audio from specific participant
}
```